Only the longest-serving employees ever appear in a supermarket chain's seat-count report for Claude Enterprise. The total never changes, even in hiring season. The script makes one request to the Compliance API for the organization's users and ignores everything outside `data`.

It is reading only the first page. The directory endpoints, such as List organizations and List organization users, paginate with a token. When `has_more` is `true`, the script must pass the returned `next_page` value back, unchanged, as the `page` query parameter:

```bash
curl --fail-with-body -sS -G \
  "https://api.anthropic.com/v1/compliance/organizations/91012d09-e48b-438e-a489-1bebfd8fa6f9/users" \
  -H "x-api-key: $ANTHROPIC_COMPLIANCE_ACCESS_KEY" \
  -H "anthropic-version: 2026-10-21" \
  --data-urlencode "limit=500" \
  --data-urlencode "page=page_8aW5kZXgicG9zaXRpb25fdG9rZW5fOTE0"
```

It repeats this while `has_more` stays `true`. The Compliance API's Activity Feed pages differently, with `before_id`/`after_id` cursors, so paging logic written for the feed does not carry over.